**Claude runs behind the scenes in our app. Can we skip the platform ZDR paperwork?**

*It tags uploaded product photos, and customers have no way to give it instructions.*

Possibly, but it takes confirmation from Anthropic. The people outside your company who use your product or service are your end users. When they can't direct or prompt the model, start by classifying each offering in your product. If your Anthropic account team then confirms that you have only non-promptable offerings, the Platform Zero Data Retention terms aren't needed for those offerings. Bring three more questions to the account team: how the zero data retention (ZDR) eligibility check for end customers applies to you, how you should separate traffic, and how many user profiles you need.